A theatre's box-office agent delegates seat searches to a subagent. Until now, the developer attached the seating tool and a pasted token whenever a session started, and wants the server to obtain tokens instead.

Workload authorization grants, a beta feature of self-hosted Claude Managed Agents, do this by trading a server-signed JWT that identifies the agent for an OAuth access token. The per-session habit has to go. The MCP server must be declared on the agent, not on the session, with its toolset and its exact URL, and the declaration has no `auth` field.

Next, the authorization server that protects the seating tool must allow the box-office agent's ID for this MCP server and scope. It must also allow the ID of each subagent that calls that MCP server, which here includes the seat-search subagent.